`"version": 1` is what every new agent reports in Claude Managed Agents (beta). The number goes up whenever an update changes the agent. Alongside it, the create response adds an ID, a resource type and timestamps, as in this excerpt of an example response:

```json
{
  "id": "agent_01HqR2k7vXbZ9mNpL3wYcT8f",
  "type": "agent",
  "version": 1,
  "created_at": "2026-04-03T18:24:10.412Z",
  "updated_at": "2026-04-03T18:24:10.412Z",
  "archived_at": null
}
```